# Catalog of rejected requests: four 400 errors around Claude's thinking settings

A Messages API request turns off thinking by setting `thinking.type` to `disabled` or `between_tools`, whichever the model accepts. Each entry below names a trigger for a 400 error and a way to avoid it.

**1. A value the model doesn't support.** A model accepts one of the two values or neither. The Models API reports this under `capabilities.thinking.types`, and a value with `supported` set to `false` is rejected. This Python SDK code reads both flags in advance:

```python
client = anthropic.Anthropic()

model = client.models.retrieve("claude-haiku-5-5")

if model.capabilities:
    types = model.capabilities.thinking.types
    print("disabled:", types.disabled.supported)
    print("between_tools:", types.between_tools.supported)
```

The `if` confirms that `model.capabilities` is present before the nested fields are read.

**2. Thinking block clearing with thinking off.** The two settings conflict. Remove thinking block clearing from the request, or leave thinking on.

**3. `block_binding` with thinking off.** This field belongs to preserved thinking, and it is rejected when thinking is off. Leave it out of such requests.

**4. The thinking titles header from a HIPAA-enabled organization.** Thinking titles aren't HIPAA eligible. When a HIPAA-enabled organization includes the `thinking-display-titles-2026-12-01` beta header, the request is refused, and the fix is to drop the header.

The fourth error concerns thinking titles only. Turning off thinking itself, on `/v1/messages` with `thinking`, is eligible for HIPAA readiness. It is eligible for zero data retention too, with restrictions that apply to Covered Models.